Two jobs are all that a system message has to do when it toggles default subagent fan-out in a Claude API session: flip the mode and point to where the rules are written. The rules themselves belong in the description of the Workflow tool, which runs subtasks as parallel agents. For that reason the mode reminders in Anthropic's Python orchestration mode example are short on purpose; the periodic refresher reads only "Orchestration mode is still on. Use the Workflow tool; see its standing consent section."